An open-source maintainer, Kwame, has a Claude Code plugin with several optional abilities. Some users want all of them and others want a few, so he needs a readable way to record which ones a project has switched on.

He finds a model in the feature flag template, one of the examples in the plugin-dev toolkit's plugin-settings skill. The file is `.claude/experimental-features.local.md`, and its frontmatter (the YAML between the `---` lines) lists the enabled features under a `features:` key:

```markdown
---
enabled: true
features:
  - ai_suggestions
  - auto_formatting
  - advanced_refactoring
experimental_mode: false
---
```

Two other keys sit beside the list. One is `enabled`, and the other is the boolean `experimental_mode`. With that boolean set to false, the template's body says "Experimental mode is OFF (stable features only)." Kwame swaps the three sample names for his plugin's own features.